When one custom header should accompany all Claude API calls from a C# client, it can be configured once, at construction. A `Dictionary<string, string>` maps the header name to its value, such as `anthropic-workspace-id` to a workspace id. The Claude C# SDK takes that dictionary through the `ExtraHeaders` property of `ClientOptions`, and the call below carries the header without any further setup.

```csharp
using System.Collections.Generic;
using Anthropic;
using Anthropic.Core;
using Anthropic.Models.Messages;

AnthropicClient client = new(new ClientOptions
{
    ExtraHeaders = new Dictionary<string, string> { ["anthropic-workspace-id"] = "wrkspc_..." },
});

var message = await client.Messages.Create(new MessageCreateParams
{
    Model = "claude-opus-5-6",
    MaxTokens = 1024,
    Messages = [new UserMessageParam { Content = "Hello" }],
});
```